Heavy coding requirements, uneven support for languages other than English, and the loss of accumulated AI expertise on changing platforms were three obstacles said to keep AI development from being easily accessible to all before Claude. The third left users owning none of their digital intelligence. This account of the barriers comes from Anthropic's case study on ChatAndBuild, a no-code app development platform.